Claude Sonnet 5.6 lands between 98.0% and 99.2% of its own English score for 12 of the 14 non-English languages in Anthropic's zero-shot Global-MMLU results. Bengali marks the low end of that band and Spanish the high end. The two exceptions are Swahili at 97.7% and Yoruba at 95.0%. Global-MMLU is a multilingual extension of the MMLU test set, and these figures compare languages within Sonnet 5.6 only.